**What counts as a hit in the contextual retrieval evaluation**

A near match earns no credit when retrieval is scored in the Claude Cookbook guide to contextual retrieval from September 13, 2024. A retrieved result counts only if its text equals the expected golden chunk character for character once leading and trailing whitespace is removed with Python's `.strip()`. Which text gets compared depends on the result's metadata: the value under `original_content` if the key exists, otherwise the value under `content`. The lookup that expresses this order is:

```python
doc["metadata"].get("original_content", doc["metadata"].get("content", ""))
```